A junior mobile developer named Tobias has just opened his first pull request at a new job. He would like to see what an automated review finds before his teammates do, without anything appearing publicly on the pull request yet.

Anthropic's Code Review Plugin for Claude Code suits this because its one command, `/code-review`, prints to the terminal only unless told otherwise. The usage is `/code-review [--comment]`, where the brackets mark the flag as optional. Adding `--comment` posts the review as a comment on the pull request.

```bash
# On a PR branch, run locally (outputs to terminal):
/code-review

# Post review as PR comment:
/code-review --comment
```

Tobias runs the first form on his branch and reads the findings privately. If he later wants the team to see the review, the second form puts it on the pull request.